**Ending up with complete text when deltas were shed**

Under load, Claude Managed Agents (beta) might stop sending deltas partway through an event, leaving the on-screen preview short. A Python client gets the full reply by treating the preview as temporary. It takes the snapshot out of its `previews` map, passes it with the new event to `accumulate_managed_agents_event`, and displays the content that comes back. The event that triggers this step, and closes the preview as the record, is the buffered `agent.message`.

```python
if event.type == "agent.message":
    final = accumulate_managed_agents_event(previews.pop(event.id, None), event)
    print("".join(block.text for block in final.content))
```